One team at a biotech company already has approved access, and a second team with different work now asks the account admin how to get its own. The Binder Gauntlet guide in Anthropic's anthropics/life-sciences repository explains the arrangement in its notes on adapting a declared use case.

According to the guide, an organisation can hold more than one grant. Each grant is one team and its declared use case, with up to 100 seats. The admin adds another use case in the Verification Portal, where it is reviewed like the first.

One limit matters for planning. The guide notes that, at the time it was written, only the organisation's default grant applied outside Claude Science and the Console. The admin should tell the second team about this before it decides where to work.